**Q: Printing `response.content` after my Claude agent finishes dumps a list of blocks. What do I show the end user?**

Show the `.text` of the first text block in that list. When the agentic loop exits, meaning `stop_reason` is no longer `"tool_use"`, the `response` variable holds the last reply, and its `content` contains the natural-language answer in a block whose `type` is `"text"`. With the Python SDK, search by type and read the attribute:

```python
final_text = next(block for block in response.content if block.type == "text")
print(final_text.text)
```

These lines belong after the `while` loop, not inside it. In Anthropic's calendar agent tutorial with `claude-opus-5-6`, the expected output is a sentence confirming that the weekly standup is set for the next four Mondays at 9am with Alice, Bob and Carol invited.